Every Monday a retail planner uploads the same kind of sales export, and every Monday she explains again how that file's columns should be read. She would like the analyst to keep those habits from one chat to the next. The assistant-ui × Claude Managed Agents quickstart suggests a memory store extension for this, offered once the base app works.

The store is attached as a resource when the session is created:

```
resources: [{ type: "memory_store", ... }]
```

In the quickstart each conversation is its own Managed Agents session, and attaching the memory store at session create lets the spreadsheet analyst remember per-dataset conventions across chats. The remaining fields of the resource come from the `/claude-api` skill's `shared/managed-agents-*.md` docs, which the quickstart's CLAUDE.md names for exact shapes.